A freelance translator on Claude Pro spent part of an evening in December 2025 answering Claude's survey questions. Weeks later she wondered what her answers were for, and whether they would stay inside the company or lead to something public.

Her session was run by Anthropic Interviewer, the research survey tool available on Claude Free, Pro and Max. For sessions completed in December 2025, Anthropic uses the survey responses for three purposes: to conduct research, to improve its models and services, and to publish its results. All three uses follow the way Anthropic handles Feedback data. The translator can therefore expect her responses to feed Anthropic's research and model improvement, and she can expect Anthropic to publish the results of that research.